**The `custom_tool_use_id` and `content` fields**

In Claude Managed Agents, `custom_tool_use_id` is the field of a `user.custom_tool_result` event that identifies which call the result answers. Its value is the `id` of the `agent.custom_tool_use` event, an ID such as `sevt_abc123`, read as `event.id` in the Anthropic Python SDK's beta sessions API. The companion field `content` holds the output as a list of content blocks, for example a text block.

```python
{
    "type": "user.custom_tool_result",
    "custom_tool_use_id": event.id,
    "content": [{"type": "text", "text": "All 42 tests passed."}],
}
```